**Knowing when to stop chasing a credit**

A retry loop for Claude's fallback credit beta should stop adjusting the request in two situations. In one, the token is beyond use because 5 minutes have gone by or because it was single-use and can't be used; `usage.fallback_credit` reports that as `expired`. In the other, the response was delivered with no credit and no edit would matter. Choosing `strict` over `best_effort` doesn't rule this out, since either mode can report it as `reprice_unavailable` or `not_enabled`.